**Q: I'm curious about the motivation here. When Anthropic put an AI agent in front of people shopping for Claude, what was it actually trying to achieve?**

Carl Johnson, a sales development leader at Anthropic, named goals for both customers and reps in his September 30, 2026 article about the company's buying agent, a Claude-powered chat agent for prospective buyers. For customers, the team wanted everyone to get a knowledgeable answer at any hour and in any language. It also wanted them to be able to buy however they preferred, which Johnson said often means without talking to a sales rep. For the sales team, the goal was to have reps spend their time on the conversations where they can change the outcome.